Opening a second connection to a Claude Managed Agents (beta) session does not carry over the preview setting of the first, because the opt-in belongs to each stream connection. The new connection has to list the event types that it wants previewed, one entry per type, choosing from `agent.message` and `agent.thinking`. An unrecognized type produces a 400 error, and so does exceeding 100 entries in one request. The entries go in the `event_deltas[]` query parameter, which the Python SDK sets through `event_deltas`:

```python
client.beta.sessions.events.stream(
    session.id, event_deltas=["agent.message"]
)
```